A finance developer at a furniture retailer sends Claude a PDF of sales charts and asks for revenue per item sold. Across repeated runs she notices that the final figure is sometimes off, and she has begun rechecking every division herself.

This symptom is described in the Claude Cookbook recipe on charts and slide decks, published March 3, 2024, whose code calls `claude-sonnet-5-5` through the Claude API. Asked "What was 2016 revenue per retail unit sold?" about Carvana's annual report, Claude divided $365 million by 18,761 units and answered about $19,455. The recipe notes that sampling this question repeatedly will occasionally give an incorrect final answer because Claude gets the arithmetic wrong.

The suggested remedy is to provide Claude with a calculator tool, meaning a tool that Claude can use for the computation. Her application should offer one for chart questions that involve calculating with the charted values.